`prompt_on_new_projects` is an optional boolean on the `claude_project_tag_key_updated` activity in the Compliance API feed, `GET /v1/compliance/activities`. A value of true means that someone creating a Claude project is now asked for a value for the tag key, a project label such as a cost code. The field is present only for two values of `action`: `"prompt_on_new_projects_updated"` and `"unarchived"`.

```json
{
  "type": "claude_project_tag_key_updated",
  "action": "prompt_on_new_projects_updated",
  "prompt_on_new_projects": true
}
```

Other fields of the activity are left out of this excerpt.